Whether to rely on lower-confidence material is a lawyer's decision, not Claude's. So when regulatory text is incomplete or unclear and the indexed source lacks the fuller rule, Claude is told to pause, say what it has and what is missing, and let the user choose. The user can paste the whole text, point to a primary source, end the work there, or allow a web search whose results are tagged `[web search — verify]` and should be checked against the issuing authority. Anthropic's claude-for-legal policy-diff skill calls this rule "no silent supplement."